**Q: So if I run subpoena-triage, I get a finished objections letter that I can send to the other side, right?**

No. The subpoena-triage skill in Anthropic's litigation-legal plugin tells Claude to draft a structured objections outline showing which objections apply and why. It is not the final objections letter. The user finalizes that, often with outside counsel. Each objection in the outline has three parts: its legal basis, with a pinpoint citation from the forum's rule researched in the skill's Step 0; its specific application to the subpoena, naming which categories and which custodians; and a strength rating of strong, reasonable or weak.